Suppose a Python command-line agent should log every event from Claude as it comes in, then record the whole message once the turn is over. One keyword argument and one method cover both jobs on the beta tool runner, the Python SDK helper that automates the tool loop. Passing `stream=True` when creating the runner turns each iteration into a `BetaMessageStream` with events to loop over. The assembled message for the turn then comes from `get_final_message()`, called on that stream.

```python
# runner was created with client.beta.messages.tool_runner(..., stream=True)
for message_stream in runner:
    for event in message_stream:
        print("event:", event)
    turn_message = message_stream.get_final_message()
    print("message:", turn_message)
```